**About one hour: renewing Zoom MCP access**

About 1 hour is the expiry that the OAuth setup guide of the partner-built Zoom plugin gives for the bearer token passed to the Zoom MCP (Model Context Protocol) server. Continuing past that point means trading in the stored `refresh_token`. The guide describes the exchange as returning both a replacement `refresh_token` and a fresh copy of the short-lived credential itself, the Zoom OAuth `access_token`.